Inside `run_evaluation`, the Python function that drives the Claude Cookbook "Tool evaluation" notebook (September 10, 2025), work happens in two stages. First, `parse_evaluation_file` reads the XML evaluation file and returns a list of tasks. A plain `for` loop then hands each task, the tool list and the task's index to `evaluate_single_task`, which runs and scores that one task. The tasks run one after another, and each returned result is appended to `results`.

```python
tasks = parse_evaluation_file(eval_file)

results = []
for i, task in enumerate(tasks):
    print(f"Processing task {i + 1}/{len(tasks)}")
    results.append(evaluate_single_task(task, tools, i))
```